**Our diff changes only the model name. Can the effort level shift anyway?**

*We run an enterprise ticket-routing agent on Claude Sonnet 5.5. I'm assuming that any setting we don't send stays the same across versions.*

Effort is a setting that does move. When a request leaves effort unset, Claude Sonnet 5.5 uses `high` and Claude Sonnet 5.6 uses `medium`, so the one-line diff lowers the level your agent runs at. Set `high` explicitly if you want to keep it. A given level doesn't produce the same amount of thinking on both models, so try several levels against your own tickets. As for fit, Claude Sonnet 5.6 offers the best combination of speed and intelligence for well-scoped coding, agent, and enterprise workloads.